"AI Fluency for creative work" on Claude Academy names five common outcomes of a Delegation decision, meaning a decision about when and how to apply AI to creative work. One line divides them: whether AI-generated material appears in the final work that the audience encounters. No AI, Consultant, and Tool Builder fall on one side. Co-Creator and Medium fall on the other.